**When testing lower effort on Claude, I usually trim the prompt a bit too, and sometimes try another model. Still a fair comparison?**

No, because you can't tell which change caused the result. In a fair effort sweep on the Claude API, the requests for each setting are byte-identical apart from one field, `output_config.effort`, and the same model serves all of them. For a model that accepts these two levels, this fragment is the only part that differs:

```json
"output_config": {"effort": "low"}
```

```json
"output_config": {"effort": "medium"}
```

A shorter prompt or a different model may be worth testing, but each is a separate change that needs its own run against your eval.